# Troubleshooting the Curriculum Impact Exercise in Claude Academy

These entries cover "Exploring AI's Impact on Your Curriculum", the exercise in the lesson "AI's impact and your discipline" in Claude Academy's course on teaching AI Fluency. In it, an educator talks with Claude to analyze AI's impact on a discipline systematically and to articulate a position.

**The conversation is running past 10 minutes.**
Nothing needs fixing. Ten minutes is the estimated time, and it is given only as a reference. The exercise encourages you to take your time and make the conversation meaningful.

**You are unsure whether to open a new conversation.**
Either route is allowed. You can start a fresh conversation with Claude or continue from previous lessons.

**The discussion isn't tied to the course or to your field.**
Check the setup steps. You should have provided the course transcripts, shared your teaching and disciplinary context, and explained that you are analyzing AI's impact on your specific discipline.

**The conversation lacks a goal.**
Tell Claude that you will be creating a position paper articulating your perspective on these changes. Stating this is part of the setup.

**Your answers to "Why learn XYZ when AI can do it?" could apply to any subject.**
The exercise calls for compelling, discipline-specific answers, developed by working through specific examples. Bring in questions about particular topics you teach and take them one at a time.

**You wonder whether your own knowledge still matters here.**
The lesson treats it as essential. Disciplinary expertise means understanding your field's core values, methods, and ways of thinking. Along with pedagogical and assessment expertise, it is the foundation for meaningful AI integration.